The deal-team-summary skill in Anthropic's corporate-legal plugin (anthropics/claude-for-legal) sets three default audience tiers for diligence briefs, using red, yellow and green as severity labels for findings. A board or exec sponsor gets the top 3-5 material issues, price/structure impact and decision items, without category detail, green findings or process. The deal lead gets all reds, all yellows, progress, decision items and next steps, without green finding detail. The working team gets everything, with nothing withheld. When the tier isn't obvious, the skill tells Claude to ask.